Thirty days is the retention period to keep in mind when pulling Zoom Video SDK session data to calculate participant-minutes, the summed session durations on which the Video SDK is billed. The partner-built Zoom plugin for Claude, in anthropics/knowledge-work-plugins, states this figure in its minutes-calculation guide. The data that the 30-day period applies to is that of the Video SDK Session Quality API.